How does one fixed set of instructions end up being about whatever subject a person types? A graduate student in materials science asks this while reading the research-agent demo in Anthropic's claude-agent-sdk-demos GitHub repository. He wants to look into battery chemistry today and something else tomorrow without rewriting anything.

The answer is in the first line of the prompt in `research-agent/.claude/commands/research.md`, the file that defines the `/research` slash command:

```
Research the following topic thoroughly: $ARGUMENTS
```

`$ARGUMENTS` is a placeholder that stands for the topic supplied with the command. When the student types `/research` followed by his subject, that subject takes the placeholder's spot, and the rest of the file, with its research strategy and quality standards, stays the same for every topic.